**Describing a retrieved passage to Claude in Go**

A retrieved passage sent to the Claude API as a `search_result` block can be described by where it came from, what it is called, what it says and whether citations are on. The Anthropic Go SDK maps these four things to struct fields. An origin like `"https://docs.example.com/auth"` goes in the string field `Source`, and a name like `"Authentication"` goes in the string field `Title`. The passage belongs in `Content`, and the citation setting belongs in `Citations`. All four are fields of `anthropic.SearchResultBlockParam`.

```go
var r anthropic.SearchResultBlockParam
r.Source = "https://docs.example.com/auth"
r.Title = "Authentication"
```